**From open question to finished slide deck**

A consultancy's developer is building a research assistant. An analyst poses a market question in the morning, and the assistant should investigate for hours and deliver a completed spreadsheet and slide deck. The partners want the most capable model they can get.

Claude Fable 5.2 fits. It is Anthropic's most capable model open to all customers, built for demanding reasoning and long-horizon agentic work. Its model ID is:

```
claude-fable-5-2
```

On Claude Platform, it is the model to consider starting with when an application needs the highest available capability. Example use cases are agent sessions that run for hours, multistep deep research, and analysis carried through to a finished document, spreadsheet, or deck.

Because the assistant combines all three, the developer starts with Claude Fable 5.2 and tests it with the firm's actual prompts and data.